# Decision Guide: Getting a Claude Plugin to Teammates

A Claude plugin is a set of files that teaches Claude a specific job through skills, connectors, and sub-agents. Building one does not put it in a colleague's hands, because sharing is not automatic. The author has four routes to choose from, and three questions separate them.

**Do teammates need later versions?** Host the plugin on GitHub. Plugins tend to change with use, as a missing step is added or the criteria are adjusted, and GitHub hosting lets teammates get those updates from the author.

**Is the audience a few named people?** On a Team or Enterprise plan, select Share to give the plugin to specific people. This option is limited to those two plans. Handing over the plugin as a `.plugin` file is another way to pass it to a colleague.

**Should the whole organization have it?** Ask an admin to provision the plugin across the organization. The admin then has a second choice to make: the plugin can be made available for people to install themselves, or it can be installed by default.

| Need | Route | Condition |
|---|---|---|
| Pass along the plugin as a file | `.plugin` file | None beyond having the plugin |
| Let teammates get the author's updates | GitHub hosting | Author hosts the plugin there |
| Reach specific people | Share | Team or Enterprise plan |
| Cover the organization | Admin provisioning | Requires an admin |